**Q: How do I manually tell Claude to remember one particular thing, like the framework my team uses? My organization hasn't moved off legacy memory yet.**

Add it as an edit. In Claude's legacy memory experience, go to **Settings > Your Claude** and select "Manage" next to **Your memory**. In the older Settings layout, go to **Settings > Capabilities** and click "View and manage memory" instead. Then add the information as an edit.

This is also how to fill gaps after importing memory from another AI provider, since Claude may not retain imported personal details unrelated to work. These steps apply to the small number of Team and Enterprise organizations on legacy memory, who see **Memory** in **Settings > Capabilities** or a **Generate memory from chat history** setting.